**If I leave `status` off a `tool_result`, is the call still open?**

No, that block ends the call. Async tools on the Claude Messages API sort `tool_result` blocks into two kinds by whether they end the call:

- A **running result** is a `tool_result` block with `status: "running"`. It leaves the call open.
- A **final result** is any other `tool_result` block. It ends the call.

A block without `status: "running"` therefore counts as final. For a test run that takes minutes, your application sends a running result when it starts the tests, which keeps the call open, and sends a final result with the outcome when the tests finish.